**Q: I've shipped a few SDK integrations, and my instinct is to keep token signing out of the mobile app. For Zoom Video SDK in React Native, should my server be the one creating the JWT?**

Your instinct matches the guidance. The `zoom-video-sdk-react-native` skill, part of the partner-built Zoom plugin in anthropics/knowledge-work-plugins, puts it as a requirement: "JWT generation must stay backend-side." The wording is "must", so the skill treats this as a rule and does not offer generating the JWT inside the React Native app as an alternative.

The same idea shows up in the skill's description, which lists "backend JWT token flows" among the things it covers when you build with `@zoom/react-native-videosdk`.